For years the team behind a car-repair estimate tool has configured its Claude clients with an API key and an authentication token together, on the theory that sending everything is safest. The tool has parts in Python, TypeScript, and C#.

That habit worked because Python v1, TypeScript v0, and C# v12 sent both credentials when a client had both, each in its own header. The SDKs for Claude API version `2026-10-21` (Python 2.0.0, TypeScript 1.0.0, C# 13.0.0) put the API key in `Authorization: Bearer <key>`, the header the token already used. Since the two now share a header, an SDK client holds one credential.

The team has to choose one per client. Passing two raises `ValueError` in Python, throws a `TypeError` in TypeScript, and throws an `ArgumentException` in C#.